A VP of engineering discovers that three teams have each built their own way of running agents. She is weighing whether to put one central group in charge and shut the others down.

Boris Cherny put a similar question to Ramp in Anthropic's Office Hours interview, asking whether automations are built by the teams closest to them or by a central dev infra or AI team. Ramp CTO Rahul Sengottuvelu said it has been "surprisingly, very decentralized," and that Ramp is very happy about that. Some teams maintain abstractions: the Inspect team looks after Ramp's background agent, which is a bedrock for a lot of the automations. Competing harnesses also exist, and he said Ramp wants more of that. "All we can do is build a great product, so other teams are incentivized to build on top of us," he said. Ramp has tried not to prevent anybody from doing what they want.